A system can appear to have quality control while having none. According to Anthropic, this happens in generator-verifier setups (one agent drafts, a second agent evaluates) when a team builds the loop but never defines what verification means, and it is the way teams most often fail with the pattern. A verifier with no criteria beyond deciding whether the output is good simply approves what it receives. Anthropic refers to this as the "early victory problem."